An engineering manager has been asked to review the instruction packages that her team wrote for Claude, and she wants a few principles to check them against.

Anthropic's "Complete Guide to Building Skills for Claude" names three core design principles for skills, which are folders of instructions built around a SKILL.md file. The first is progressive disclosure: a three-level system of YAML frontmatter, SKILL.md body and linked files, which the guide says minimizes token usage while maintaining specialized expertise. The second is composability: Claude can load multiple skills simultaneously, so each should work well alongside others. The third is portability: skills work identically across Claude.ai, Claude Code and the API, provided the environment supports any dependencies that the skill requires. Her review can take each folder through progressive disclosure, composability and portability in turn.